A developer runs a legal-research assistant on the Claude API, and the monthly bill has doubled. Her first idea is to swap in a smaller model. That move belongs near the end of the list.

Cost levers on the Claude API come in two kinds. Free wins lower spend without lowering output quality: prompt caching, input-token hygiene, loop hygiene, output-token hygiene and batch processing. Tradeoffs give up intelligence to save money: budgets, effort, model choice and multi-model architectures.

She applies the free wins first, beginning with prompt caching, and considers tradeoffs only afterward. The reason for the order is that each tradeoff changes what the model can do, and overshooting costs quality that the free wins never touch. The unit she tracks is cost per completed task, because a cheaper model that fails still bills its tokens and then the retry.